A developer building a code-review bot in Python wants a small function that asks the local SPIRE Agent for an identity token whenever the Claude client needs one, but is unsure how to connect and what form the audience takes.

The py-spiffe library, a SPIFFE Workload API client, supplies this token provider for Workload Identity Federation with the Anthropic Python SDK. `JwtSource()` connects to the SPIRE Agent socket at `SPIFFE_ENDPOINT_SOCKET`. The `audience` argument is a set of strings, and `.token` holds the JWT-SVID, the workload's signed identity token:

```python
from spiffe import JwtSource

AUDIENCE = "https://api.anthropic.com"
jwt_source = JwtSource()

def fetch_jwt_svid() -> str:
    svid = jwt_source.fetch_svid(audience={AUDIENCE})
    return svid.token
```

Pass the function as `identity_token_provider` to `WorkloadIdentityCredentials`, imported from `anthropic`. The SDK calls it before each token exchange.